`.terraform.lock.hcl`, Terraform's lock file, should be committed to version control in any project that uses the Anthropic Terraform provider (`anthropics/anthropic`, beta). It is one of two project-level setup rules for the provider. The second concerns Terraform itself: run version 1.11 or later, because write-only secrets need that release or a newer one.